Whether Anthropic accepts or denies a covered request to a Claude organization can depend on the public IP address that the request comes from. That address is checked against organization-wide ranges, and a request with no allowed match is denied. The ranges form the organization's IP allowlist, a beta feature. An admin or owner creates it in settings, and teams that want to update it from their own systems use the Admin API.